Entity Disambiguation is a section of the generated skill template in the data-context-extractor skill, from Anthropic's data plugin (anthropics/knowledge-work-plugins). It tells the generated skill to clarify which entity users mean when they mention an ambiguous term. The example format, meant to be customized based on discovery, uses the word "User" and ties each meaning to a table and an ID field:

```markdown
**"User" can mean:**
- **Account**: An individual login/profile ([PRIMARY_TABLE]: [ID_FIELD])
- **Organization**: A billing entity that can have multiple accounts ([ORG_TABLE]: [ORG_ID])
- **[OTHER_TYPE]**: [DEFINITION] ([TABLE]: [ID])
```